**So I keep hearing that the assistant inside Slack runs on Claude, and that practically everyone at Salesforce uses it. Have I got that right?**

Yes on both counts. Claude powers Slackbot, the AI assistant built into Slack. Anthropic's Salesforce case study, originally published Oct 26 2026, reported that 99% of Salesforce employees used Slackbot, which it also described as nearly every employee. The study said Slackbot was driving an estimated 8.1 million hours of annualized productivity gains, up more than 2x quarter over quarter. The 8.1 million hours is an estimate expressed as a yearly rate, and the 2x describes growth in those gains from one quarter to the next.